An Owner or Primary Owner who wants Claude Enterprise data protected by the company's own Google Cloud KMS key completes a two-part dialog box. The first part takes a **Display name**, the **Google Cloud KMS** provider and a checkbox about having read the documentation on customer-managed encryption keys (CMEK), followed by **Continue**. The second shows the **Organization label** to compare against the key and takes the full resource name in **Key resource name**, followed by **Add**. Adding is irreversible. Start from **Add key** under **Encryption keys**, found in claude.ai at **Organization settings**, Data and privacy.